Computing a pass rate for a Claude API cost comparison requires marking each output as good or bad, and price decides how. Outputs that can be tested, validated as JSON or scanned for required fields suit an automated checker. Known correct responses allow a diff against golden answers, and a person can score outputs with a brief rubric. Only when none of these cheaper routes is available does it make sense to have a model do the grading. That option, the model-graded judge, adds to the API bill.